The membership roster of the Model Context Protocol (MCP) Transports Working Group names the group's current members. It sits in the Members section of `GOVERNANCE.md` in the `modelcontextprotocol/transports-wg` repository on GitHub, at `https://github.com/modelcontextprotocol/transports-wg/blob/main/GOVERNANCE.md#members`. The Transports Working Group is the group that evolves MCP transport bindings and transport-adjacent protocol architecture, and approval of a new WG Member rests with WG Member sponsors.